Messages API support for parallel tool use carries the status Available, and it covers all models. Parallel tool use means that one Claude response can contain several `tool_use` blocks, each a request to run a tool. The status is the same on seven platforms: the Claude API, Claude Platform on AWS, Amazon Bedrock, Amazon Bedrock (bedrock-runtime), Claude Models on Google Cloud (Anthropic managed), Claude Models on Google Cloud (Google managed), and Microsoft Foundry.